Sycophancy, verbosity, over-caution and loose confidence calibration can be understood as fingerprints of how large language models in general are trained. The process has two stages: pretraining and fine-tuning together convert a raw text predictor into the helpful assistant a person talks to. This account of training, along with the distinction between generative AI and classification or prediction AI, is taught on Claude Academy in "AI capabilities and limitations".